A smooth upgrade is what a .NET team should be able to count on when it installs a newer release of its Claude API library. That expectation rests on backward compatibility, which the Anthropic C# SDK treats as a serious concern. It is not absolute, though. A minor release of the `Anthropic` package may still break compatibility where the change concerns undocumented, technically public internals or is unlikely to affect most users, the two cases in which the package departs from Semantic Versioning (SemVer) conventions.